A freelance backend developer named Tomás is setting up the configuration file for a client's new Zoom integration. Two values are still blank: the address that every request starts with, and the location of the machine-readable description he can check paths against.

For the Zoom Revenue Accelerator API, both appear in the Revenue Accelerator reference of the Zoom plugin, a partner-built Claude plugin in the anthropics/knowledge-work-plugins repository. The base URL is `https://api.zoom.us/v2`, and the canonical OpenAPI JSON is published at https://developers.zoom.us/api-hub/iq/methods/endpoints.json. The plugin's endpoint inventory mirrors that OpenAPI document.

Tomás joins each endpoint path to the base URL. Listing conversations, for instance, becomes:

```
GET https://api.zoom.us/v2/zra/conversations
```

For authentication details, the reference points to a separate file, `authentication.md`.